Claude Tag sessions, which the Compliance API remote session endpoints return to Claude Enterprise organizations, lose their transcripts in four cases:

* The channel is removed from Claude Tag, apart from what a channel removal leaves.
* The channel is deleted in Slack.
* The Slack workspace or Enterprise Grid is disconnected.
* The Slack app is uninstalled from a workspace.

The transcripts are not deleted when the organization-wide installation is removed from an Enterprise Grid.